**Finding text in a Claude conversation in VS Code**

To locate something said earlier in a chat, use conversation search in the Claude Code VS Code extension. If your chat panel is in the sidebar, confirm two things beforehand: the extension is at version 2.1.339 or later, and the **New Look** setting is on. Then click inside the chat panel and press the search shortcut, which is `Ctrl+F` on Windows/Linux and `Cmd+F` on Mac.